The prefixes `claude_gen_file_` and `claude_file_` can both appear within `generated_files`, the array of files the assistant created through tool use in a Claude Enterprise chat. For that reason, a Claude Compliance API client that downloads content or gets metadata should treat each ID as an opaque string and select the endpoint by where the ID came from. The prefix matters only when deleting files that Claude gave a user. Abbreviated:

```json
{
  "generated_files": [
    {"id": "claude_gen_file_01TbR8wAcCeFhJkLnPqStUvX"},
    {"id": "claude_file_01Qm7RzKdTgWnYbVx3HcLpE5"}
  ]
}
```